Compliance API access to the Access Transparency transparency log uses exactly the key and scope that an organization already uses for the Activity Feed. The log is Anthropic's signed, append-only record of an organization's Access Transparency events, and it has no credential of its own. Because the log is a beta feature, code that reads it should allow for changes: both the endpoints and the shapes of their responses can differ as the beta goes on.